**Limiting web_fetch to chosen hosts**

An agent's web_fetch tool can be confined to as many as 64 domains, together with their subdomains, so that URLs on any other host are not fetched. For a Managed Agents agent defined through the `anthropic_beta_agent` resource of the Anthropic Terraform provider, this is done with the string list `web_fetch.allowed_domains`. Values are bare hostnames such as "docs.example.com"; schemes, ports and paths do not belong in them. Leave the field out rather than passing an empty list, which is rejected, and do not set it alongside `blocked_domains`.

```terraform
configs = [{
  web_fetch = {
    enabled         = true
    allowed_domains = ["docs.example.com"]
  }
}]
```

The `configs` list goes inside `tools.agent_toolset_20260401`.